Which blocks of a Claude response should a browser driver handle? Without the tool runner, your loop decides, and it applies two tests to `response.content`. The block must be a `tool_use` block, and it must name the same toolset as the driver. For the beta browser toolset, the Anthropic Python SDK condition is `block.type == "tool_use" and block.toolset_name == browser.toolset_name`. The TypeScript SDK compares the block's `toolset_name` with the driver's `toolsetName`:

```typescript
const calls = response.content.filter(
  (block): block is Anthropic.Beta.BetaToolUseBlock =>
    block.type === "tool_use" && block.toolset_name === browser.toolsetName
);
```